Jamal, a security engineer, wants activity from his agency's Claude for Government deployment to flow into the log system his team already watches. A colleague separately wants usage numbers for a cost dashboard.

A tenant administrator, someone who manages the deployment across every organization, can serve both from the **Admin API keys** tab of the tenant admin portal. The tab creates and revokes API keys that stream audit events for every organization in the tenant, together with tenant-level activity, to a SIEM or log management system. It also creates and revokes keys that read usage and estimated cost across organizations, which suits the dashboard. The tab's name matters: where it is called **Compliance API keys**, its keys stream audit events only. In that case Jamal's log feed is covered, but those keys won't supply usage or cost figures.